An empty conversation in a new copy, despite a normal confirmation message, was a Claude Code bug before v2.1.246. It struck sessions that had begun as copies and had received no new prompt yet: one launched with `claude --resume <id> --fork-session`, one reattached after being backgrounded with `/background` or `←`, or a forked copy the user had attached to. Moving those sessions to the background by either method also dropped the conversation. Version 2.1.246 carried the whole conversation over when such a session ran `/fork`.